**Choosing a fix for effort errors in a homework helper**

A math homework helper runs with thinking off on a Claude model that limits effort in that state. Its logs show two kinds of 400 error from the Claude API. One appears when hard problems set the effort level, `output_config.effort`, to `xhigh` or `max`. The other appears when the level changes partway through a conversation.

Both errors share the same pair of fixes, and the choice depends on what the developer values:

- **Keep thinking off** (`"disabled"`, or `"between_tools"` on Claude Sonnet 5.5): pick one effort level, `high` or below, and stay at it.
- **Use higher effort or vary it between turns**: omit the `thinking` field, or request adaptive thinking.

For the second option, a hard problem can send:

```json
{
  "thinking": {"type": "adaptive"},
  "output_config": {"effort": "xhigh"}
}
```

The error text says "enable thinking", but the type `"enabled"` is the wrong value, because these models reject it.